The retry count is a number that an eval runner for a Claude app should record with each attempt. It shows how often the runner retried, for example after 429 or overloaded errors. With it stored, the difference between attempts run and attempts scored can be read from the eval's own data, instead of surfacing only on the bill.